**`headersHelperRefreshBufferSec` in Claude Desktop**

`managedMcpServers[].headersHelperRefreshBufferSec` is an integer subfield on a managed MCP (Model Context Protocol) server entry in Claude Desktop's managed configuration. It sets how many seconds before the credential expires the `headersHelper` re-runs. The default is 60, and a value of 120 would move the re-run to two minutes ahead of expiry. The subfield first shipped in v1.21459.0 on 2026-07-14.